While building an admin panel for a publishing house, a freelance developer reaches the screen for changing an existing person's membership in a workspace. Out of habit from other projects he is about to guess the HTTP method, then stops to check.

For the Claude API, the operation is Update Workspace Member, and its method is POST. The path identifies the workspace and the user being updated:

```
POST /v1/organizations/workspaces/{workspace_id}/members/{user_id}
```

Two operations in the Workspace Members resource use POST, so the path is what tells them apart. Create Workspace Member posts to `/v1/organizations/workspaces/{workspace_id}/members`, while Update Workspace Member adds `/{user_id}` at the end. The developer's edit screen must therefore send both IDs in the URL, with POST as the method.